"It just goes to our normal login," reports a support agent at a pet-boarding marketplace after adding the company's connector in Claude. She expected a prompt that lets a new person create an account with their Claude identity.

That prompt is the **Continue with Claude** dialog box from sign-up from your connector, a Signing in with Claude beta feature, and it stays off for a listing until Anthropic turns it on. Confirming that comes first. On the OAuth app's **Settings** tab in the Claude Console, the **Sign-up with Claude** column in the connector's row shows the status: **Test link only** means the box appears only on the test page, while **Live** means it reaches users within about 2 hours. If Anthropic turned it on less than 2 hours ago, the agent should wait and try again.